**Is a leftover `ANTHROPIC_WORKSPACE_ID` harmless?**

*My shell profile exports it from older work. I figured `ant` would ignore it when targeting Claude Models on Google Cloud (Anthropic managed).*

The `ant` CLI doesn't ignore it. It still sends the value of `ANTHROPIC_WORKSPACE_ID`, or of the `--workspace-id` flag, as an `anthropic-workspace-id` header. Requests to Claude Models on Google Cloud (Anthropic managed) must not carry that header, because the workspace ID is part of the URL on this platform.

Leave both unset and use the Google Cloud versions, either the `--google-cloud-workspace-id` flag or the `ANTHROPIC_GOOGLE_CLOUD_WORKSPACE_ID` variable. Substitute your own workspace ID here:

```bash
unset ANTHROPIC_WORKSPACE_ID
export ANTHROPIC_GOOGLE_CLOUD_WORKSPACE_ID=your-workspace-id
```